An analyst summarizes one long annual report many times with the Claude API, each time asking for a different emphasis: revenue, then hiring, then risks. She wants the report's processing reused while the closing instruction keeps changing.

Prompt caching handles this through the position of the cache breakpoint, the `cache_control` marker on a block. Claude caches all processing work up to and including the breakpoint, and content after it is processed normally without caching. She therefore splits her message content into two text blocks and marks the first:

```json
[
  {
    "type": "text",
    "text": "Summarize this: <long report>",
    "cache_control": {"type": "ephemeral"}
  },
  {"type": "text", "text": "Focus on hiring"}
]
```

The "Summarize this" block is cached, and the "Focus on" block is not. She can reword the second block freely, provided that the first stays identical.